**Q: I'm new to this. Could someone show me a small, complete JavaScript example that says hello to Claude through Google Vertex AI?**

With the Anthropic SDK for Google Vertex (`@anthropic-ai/vertex-sdk`), you create an `AnthropicVertex` client and call `client.messages.create`:

```js
import { AnthropicVertex } from '@anthropic-ai/vertex-sdk';

const client = new AnthropicVertex();

async function main() {
  const result = await client.messages.create({
    messages: [{ role: 'user', content: 'Hey Claude!' }],
    model: 'claude-sonnet-5-6',
    max_tokens: 300,
  });
  console.log(JSON.stringify(result, null, 2));
}

main();
```

The request carries three fields: `messages` with one `user` turn, the model `claude-sonnet-5-6`, and `max_tokens` set to 300. Since the client has no constructor arguments here, it reads the `CLOUD_ML_REGION` and `ANTHROPIC_VERTEX_PROJECT_ID` environment variables and authenticates through the standard `google-auth-library` flow.